# Reference note: which Claude refunds start on their own, and when to act

Some refunds on paid Claude plans are triggered by an account change, while other situations need action from the customer.

**No request is needed for an in-place upgrade to Team from a direct purchase.** If a Pro, Max, or Ultra plan was bought directly from Anthropic, upgrading in place to a Team plan cancels the individual subscription automatically and produces a prorated refund for the unused portion of the billing period. The refund goes out about 24 hours after the Team payment clears. Depending on the bank, several more business days can pass before it appears on the statement.

**Account changes refund unused usage credits.** Usage credits bought directly from Anthropic are refunded in four situations:

- upgrading to a Team plan in place
- moving the personal account to an organization, for example with Bring what you can
- closing the personal account with Start fresh
- the account closing at a domain claim deadline

Credits already used are never refunded.

**A Google Play purchase needs a follow-up check.** On an upgrade to Team from a Pro, Max, or Ultra plan bought through Google Play, Anthropic asks Google Play to cancel the subscription and refund the unused time. One to two weeks is the usual wait. The customer should look at Google Play and cancel there if the plan remains active.

**A locked-out account requires the customer to make contact.** Someone who can't log in to the account tied to a payment, for example after losing access to the sign-up email account, contacts Claude's Support team from another email address with the inaccessible account's address in cc. The customer then writes back to cancel the paid plan and request the refund.